Versine's plugin for Claude includes six scheduling tools. Three concern scheduled settle-ups: `schedule_settle_up`, `list_scheduled_settle_ups` and `pause_scheduled_settle_up`. The other three concern request schedules: `schedule_request`, `list_request_schedules` and `stop_request_schedule`. The Versine listing names a payment that repeats every month as one of the things the plugin can set up.